**`slack` and `settings` in `anthropic_beta_claude_tag_slack_channel`**

`anthropic_beta_claude_tag_slack_channel` is a Terraform resource that sets a Slack channel up in Claude Tag and manages its settings through the beta Claude Tag API (Claude Enterprise only). `slack` takes Slack's own IDs, and `settings` takes the configuration.

```hcl
resource "anthropic_beta_claude_tag_slack_channel" "incidents" {
  slack = {
    workspace_id = "T01ABCD2EFG"
    channel_id   = "C0123456789"
  }

  settings = {
    enabled      = true
    instructions = "Lead with what's broken and who's affected."
  }
}
```

Running `terraform apply` turns Claude on in the channel and stores the instructions. If the channel was already set up, that first apply permanently clears stored settings that `settings` omits.